**`agent_executor.invoke`**

`agent_executor.invoke` runs the LangChain XML agent built in the Claude Cookbook's Python RAG tutorial (March 14, 2024, langchain 0.1.11), where `agent_executor` is the `AgentExecutor` holding the agent and its tools. The method takes a dictionary with the user's text under `input` and the previous conversation under `chat_history`, which is an empty string in this call. The answer is read from the `output` key of the result:

```python
user_msg = "can you tell me about llama 2?"
out = agent_executor.invoke({"input": user_msg, "chat_history": ""})
print(out["output"])
```